Code that calls the Claude API from Cloudflare Workers or Vercel Edge Runtime can use the same library as code running on a Node.js server. For Node.js, the floor is 20 LTS, and the release must not be past its end of life. Deno qualifies from v1.28.0, Bun from 1.0 and Nitro from v2.6. The library that covers all six of these runtimes is the Anthropic TypeScript SDK, packaged as `@anthropic-ai/sdk`.